**Q: So if a Medallion engineer asks about a payer rule in Slack, Claude Tag is drawing on the company's own material, like what their experts said before? Have I got that right?**

Yes. Claude Tag is Anthropic's beta product that brings Claude into Slack as a teammate. At Medallion, which automates provider credentialing, licensing, and payer enrollment, it answers an engineer's payer-rules question from three kinds of material: past expert responses, historical data, and unstructured internal resources. Anthropic's September 14, 2026 article says this breaks the knowledge silo, because the expertise accumulates in the Slack channel instead of in one person's head. Those answers previously lived with a small group of in-house healthcare domain experts.